Lena is updating the TypeScript types in her Model Context Protocol (MCP) client. Her old code kept the agreed protocol version in a variable set at connection time, and she needs to know where it belongs once each request stands alone.

SEP-2575, an MCP proposal created on 2025-06-18, says the version MUST be embedded in the `_meta` field of the request payload. It adds a required string field to `RequestMetaObject`, next to the optional `progressToken`:

```ts
export interface RequestMetaObject extends MetaObject {
  progressToken?: ProgressToken;
  "io.modelcontextprotocol/protocolVersion": string;
}
```

The new key has no `?`, so Lena sets it on every request. The SEP adds further per-request fields as well (clientInfo, clientCapabilities, logLevel). On HTTP, the value must equal the `MCP-Protocol-Version` header. Because the SEP is a Final, historical record, she confirms field names against the current MCP specification.